**Q: I'm building a little status label for our Zoom cobrowse page. It would be nice to show who the agent is when they connect and clear it when they drop off. What does the SDK give me?**

Listen for two Zoom Cobrowse SDK events. `agentJoined` passes an agent object with `agent.name`, the agent's display name, and `agent.userId`, the agent's user ID. `agentLeft` passes an agent object when the agent has disconnected.

```javascript
cobrowse.on('agentJoined', (agent) => {
  // agent.name - Agent display name
  // agent.userId - Agent user ID
});

cobrowse.on('agentLeft', (agent) => {
  // Agent disconnected
});
```

These handlers come from the Cobrowse SDK API reference in the partner-built Zoom plugin in Anthropic's knowledge-work-plugins repository. For your label, set it from `agent.name` on join and clear it on `agentLeft`.